Someone who runs phone-calling voice agents and wants to manage them from Claude, or to review what was said on past calls, can use the bolna connector on the Claude marketplace. It links Claude to Bolna, the voice AI platform on which those phone-calling agents are built and run, and it covers agent management along with call history and transcripts.